**Q: Several turns into a conversation, the Claude API started returning an error that begins with `messages.` and a number, then says effort "differs from" the earlier level. What is that number pointing at?**

It gives the position of the message that set the new effort level. Some Claude models limit effort while thinking is off (`"disabled"` or `"between_tools"`), and on them, changing effort mid-conversation with thinking off returns a 400 error such as:

```text
messages.N: output_config.effort 'low' differs from the 'high' in effect before it; effort cannot change when thinking is disabled on this model. Use effort 'high', or enable thinking.
```

Even a reduction, as in this example, is refused. Hold one level of `high` or below for the whole conversation, or switch to adaptive thinking so effort can change between turns.